The prefix check could break code that moved from Claude Fable 5.1 to Claude Fable 5.2 (`claude-fable-5-2`) or Claude Mythos 5.2 (`claude-mythos-5-2`), the models launched on November 9, 2026. On these two models, a request that failed the check while `prefix_mismatch_behavior` was unset received a 400 error, and this held for every account. Anthropic advised developers to find out, ahead of the switch, whether their code changes `system`, `tools`, or earlier messages.